Timing matters if your plan is for the whole application to share one profile under Enterprise Frontier Safeguards (EFS). Raise it with your Anthropic account team before any profile exists, not after you've made a few. This requirement applies on Claude Models on Google Cloud (Anthropic managed) and on Claude Platform on AWS, and it governs the option known as one user profile for your whole application.